Skipping a person's plugins, refusing them, or letting the event through are the only three responses that Claude Code's organizational security default gives in normal operation. Skipping is written `next.to(e, "append")`, which continues past the user tier where those plugins sit. Letting through is a plain `next(e)`. Refusal targets a caller or module by name and takes two forms: `{ refuse }` for a module whose pinned `e.tier` is `user`, and a `deny` for a caller whose `next.origin.tier` is `user`. This three-move limit describes the sec-default mod outside a stop, when a mod the organization requires has stopped running.